**I want a dashboard that counts failed Claude API calls by kind, with throttling in one bucket and overload in another. Does the Ruby gem give me something clean to group on?**

It does. Rescue `Anthropic::Errors::APIStatusError` and group on its `.type` field, which the Anthropic Ruby SDK exposes so that programs can classify errors:

```ruby
begin
  client.messages.create(
    model: :"claude-opus-5-6",
    max_tokens: 16000,
    messages: [{ role: "user", content: "What is the capital of France?" }]
  )
rescue Anthropic::Errors::APIStatusError => e
  puts e.type
end
```

The value is a Symbol. Your two buckets correspond to `:rate_limit_error` and `:overloaded_error`, so compare against Symbols and not strings. Those two are only examples of what `.type` can hold, which means the dashboard also needs room for other values.